**What shape should my custom adapter emit for a hillclimb variant's `errors`? A count, or a list of messages?**

An object of counts. In the `hillclimb/v2` `state.json` schema, the optional `errors` field on a `Variant` looks like this:

```ts
errors?: { total: number, by_class: { [cls]: number }, truncated: number }
```

`total` and `truncated` are numbers, and `by_class` maps each error class to a number. The field accounts for two kinds of attempt: the failed attempts recorded in `errors.jsonl`, and the rows marked `status:truncated`. None of them enter the means, and `report.html` reports them through a "WARNING N not scored" badge. Don't confuse this with the top-level `errors`, a string array of adapter diagnostics that is never written to `state.json`.